"Overdue" has a narrow definition in the Quality Register of the Claude for Manufacturing plugin, the dashboard that lists nonconformance reports (NCRs). A row is overdue when its due date falls before today and the row is not closed. Both conditions must hold. A row that has no due date at all is labelled "no due date" and is treated as neither overdue nor on time.